An invoice goes in, and one response from a Claude model comes out. Single-turn work of that kind, along with any project that needs low-level control, is suited to direct model access on Claude Platform. The cost of that control is ownership of the conversation history, the tool loop and any sandbox, all of which the developer supplies. The interface that offers this arrangement is the Messages API.